The software team at a solar panel installer wants an agent that works through permit paperwork, along with a way to watch its runs and look back over them later. Most of the company's systems sit on AWS, one group uses Google Cloud, and nobody wants to commit before knowing where this can run.

Claude Managed Agents covers both the agent sessions and the features for reviewing and monitoring them. It is in beta and uses this beta header:

```
managed-agents-2026-04-01
```

Four platforms offer it, each with beta status: the Claude API, Amazon Bedrock, Claude Platform on AWS, and Claude Models on Google Cloud (Anthropic managed). The AWS systems therefore have two options and the Google Cloud group has one. Supported models include `claude-opus-5-6`, `claude-sonnet-5-6`, and `claude-haiku-5-5`.